**Slug format in the litigation-legal matter-workspace skill? And what happens to an old archived matter with the same name?**

A slug is the short name that identifies a matter and its folder, and the skill wants it lowercase with hyphens. Its examples are `acme-msa-2026`, `zenith-renewal` and `vendor-xyz-nda`. On name collisions, the skill in anthropics/claude-for-legal notes that if a slug is reused across archived and active matters, the archived one is preserved under `_archived/<slug>/`. Its `new` subcommand also checks both `matters/<slug>/` and `matters/_archived/<slug>/` first and asks for a different slug if the name is taken.